**Q: I'm building a Windows app on the Zoom Video SDK and want the actual frames of someone's shared screen, rather than having the SDK draw them. What do I need to write?**

Write a delegate class for the raw data pipe, the route meant for processing shared-screen frames yourself. The Windows screen-share subscription guide in the Zoom plugin's video-sdk skill (`partner-built/zoom-plugin` in the `anthropics/knowledge-work-plugins` repository) shows the pattern. Derive from `IZoomVideoSDKRawDataPipeDelegate` and override two methods: `onRawDataFrameReceived(YUVRawDataI420* data)`, which receives each frame, and `onRawDataStatusChanged(RawDataStatus status)`, which reports the stream starting or stopping.

```cpp
class ShareRawDataDelegate : public IZoomVideoSDKRawDataPipeDelegate {
public:
    void onRawDataFrameReceived(YUVRawDataI420* data) override {
        if (!data) return;
    }

    void onRawDataStatusChanged(RawDataStatus status) override {
    }
};
```

The guide labels this Raw Data Pipe approach as advanced.